`TextBlockParam.CacheControl` marks a system prompt block for prompt caching in the Claude C# SDK. Set it to `new CacheControlEphemeral()` on the block that holds the long prompt. The blocks must be wrapped in the concrete type `List<TextBlockParam>`, since an array literal has no implicit conversion to `MessageCreateParamsSystem`, the union behind the `System` property.

```csharp
System = new List<TextBlockParam> {
    new() {
        Text = longSystemPrompt,
        CacheControl = new CacheControlEphemeral(),
    },
},
```